Article 24(2) of the DSA is the provision under which Anthropic publishes information about the reach of its online services in the European Union. The measure is the average number of "monthly active recipients" of those services in the EU, and the average is calculated over a six-month period. Anthropic posts this information in the Claude Help Center, on the page "Designated Point of Contact for Users in the EU".